Inner TLS is the TLS layer running from Anthropic to your proxy in an MCP tunnel on Claude Platform, which is in research preview. It fails when Anthropic rejects the certificate that the proxy presents. The proxy records the rejection in its own logs with the message `tls handshake failed`. In diagnostic order, inner TLS comes after the outbound connection to the tunnel edge and before routing and IP validation toward the upstream MCP server.